Imagine a list with two backup models. The requested Claude model refuses, so the original request goes to backup one. Backup one refuses as well, so the same request goes to backup two. An answer from either backup ends the sequence, and if backup two also declines, the app gets that final refusal back instead of an error. This step-by-step resend is client-side fallback, a beta feature that the Claude SDKs provide on the Messages API.